Member tools are the individual actions bundled inside Claude's browser use toolset. Adding one `browser_toolset_20260801` entry to the `tools` array of a Messages API request gives Claude 27 of them by default, including `navigate`, `read_page`, `left_click`, and `screenshot`. The toolset also has optional members, which are not part of the default set. Enabling them adds four more. Your application runs each member call against its own browser.